# Review comments on a rollout plan for EFS on Amazon Bedrock

A draft plan for adopting Enterprise Frontier Safeguards (EFS) on Amazon Bedrock, currently in beta, came up for review. Five of its statements needed correction.

**Draft: "A Business Associate Agreement (BAA) with the cloud provider makes any traffic eligible."**
This is wrong for protected health information (PHI). Traffic that contains PHI must stay out of EFS, and a cloud provider BAA is no exception to that rule.

**Draft: "BAAs have no bearing on availability."**
One kind does. An organization whose company holds a BAA with Anthropic can't currently get EFS on Amazon Bedrock. The plan should state whether such an agreement exists.

**Draft: "If Claude Opus 5.6 can go without an Amazon S3 bucket, so can every model we add."**
Claude Opus 5.6 needs no bucket only if AWS confirms that zero data retention is on for it. Don't extend that result to other models. Ask AWS before using any of them without a bucket.

**Draft: "Controls and retention will match Anthropic's EFS guide exactly."**
The beta gives no such assurance. Some controls, and data retention too, can work differently on Bedrock from the guide's description. Add a step to get the details from AWS.

**Draft: "The Cyber Verification Program needs no separate check."**
It does need one. Find out what the Cyber Verification Program requires on Amazon Bedrock, and list that check as a task to finish before using the program.